Contracts, agreements and approvals are the three kinds of work named for one eSignature plugin on the Claude marketplace. The stated benefit is faster signing with no need to move between tools, because Claude takes care of the actions in the signing service. That benefit is a claim made by the marketplace listing for the plugin, which is SignNow.